**Q: We run Claude Code through Bedrock. I understood that Bedrock installs were left off the v2 MCP client. Is that still right?**

That understanding is out of date. Claude Code 2.1.274, released September 17, 2026, changed Bedrock, Vertex, Foundry and telemetry-disabled installs to use the v2 MCP (Model Context Protocol) client by default, together with MCP 2026-07-28 negotiation with direct HTTP servers. Other installs already worked this way, and the release brought these four kinds of install in line with them.

The change came with two opt-outs, `MCP_SDK_GENERATION=v1` or `MCP_PROTOCOL_NEGOTIATION=legacy`:

```bash
export MCP_SDK_GENERATION=v1
# or
export MCP_PROTOCOL_NEGOTIATION=legacy
```

With neither one set, a Bedrock install on 2.1.274 got the v2 client and the 2026-07-28 negotiation.